Priya runs the backend for a small bike-rental service, and riders keep missing updates about their bookings. She wants to reach them through more than one channel, and she would like Claude to have skills suited to that kind of work while she builds it. Her team has already picked Novu as the notification tool.

The Claude marketplace has a listing that matches her need. The Novu plugin, found at claude.com/marketplace/plugins/novu, provides skills for building multi-channel notifications with Novu. "Multi-channel" here means notifications that are delivered over several channels instead of a single one.

It fits because the plugin's subject is the same as Priya's task: notifications, across channels, built on Novu. Her starting point is the marketplace page at that address, where the plugin is listed under the name Novu along with a description of its skills.